`us-east-2` is the AWS region to use when auditing an Amazon S3 bucket that serves as customer-owned storage for Enterprise Frontier Safeguards (beta) on Claude Platform. Open AWS CloudTrail in that region and go to **Event history**. The region stays the same wherever the bucket itself lives, so a bucket created in a different region is still checked from `us-east-2`.